# Questions and answers on managing hookify rules

Hookify is a plugin in Anthropic's anthropics/claude-plugins-official repository. Its rules are markdown files that define patterns to watch for so that unwanted behaviors can be prevented.

**What commands does it add?**
There are four. `/hookify` creates hooks from conversation analysis or from explicit instructions, `/hookify:list` lists every configured hook, `/hookify:configure` enables or disables existing hooks interactively, and `/hookify:help` shows the help.

**What does the help suggest trying first?**
Run `/hookify Warn me when I try to use rm -rf`, then ask Claude to run `rm -rf /tmp/test`, which should produce the warning. Afterward, refine the rule by editing `.claude/hookify.warn-rm.local.md`.

**Where can I find more rules to learn from?**
Look in the `${CLAUDE_PLUGIN_ROOT}/examples/` directory.

**Do rule files belong in git?**
No. Files matching `.claude/hookify.*.local.md` should be git-ignored. Add them to `.gitignore` if needed.

**How is a rule turned off without the interactive command?**
Either delete its file or set this line in its frontmatter:

```markdown
enabled: false
```

**A rule exists but nothing happens. What should I check?**
For a hook that does not trigger, the hookify help names three checks: the rule file is in the `.claude/` directory, its frontmatter has `enabled: true`, and its pattern is valid regex. The pattern can be tested with this one-liner:

```bash
python3 -c "import re; print(re.search('your_pattern', 'test_text'))"
```